A sailing school wants its booking assistant to answer questions from the course handbook, a PDF sitting on the developer's laptop. The first step is to get that PDF into Anthropic's storage with the Files API, so later requests can name it without resending it. In the Python SDK, with `client` as the SDK client, the call is `client.files.upload`:

```python
uploaded = client.files.upload(
    file=("document.pdf", open("/path/to/document.pdf", "rb"), "application/pdf"),
)
file_id = uploaded.id
print(file_id)
```

The `file` argument is a tuple of three items in order: the filename, a file handle opened in binary mode (`"rb"`), and the MIME type. The ID of the stored file is read from `uploaded.id`. The developer saves that value on the server and passes it as `file_id` in a `document` block of a Messages request.